**Q: I'm setting up a lot of Zoom Contact Center queues from a template and want to book callbacks on them too. How many separate permissions is that?**

One write scope handles the creating and booking. Per the granular OAuth scopes reference in Claude's Zoom plugin (`anthropics/knowledge-work-plugins`), `contact_center:write:queue:admin` covers creating a queue, batch creating queues with a template, and scheduling a callback on a queue.

Reading is split across two scopes. `contact_center:read:queue:admin` covers getting a queue, listing queue templates, and listing a queue's scheduled callbacks availability. Listing the queues themselves is separate and needs `contact_center:read:list_queues:admin`. If your app also browses templates, checks callback availability and lists the resulting queues, it would request all three.